**Async tools make the idle event unreliable as a trigger**

Async tools let the agent in a Claude Managed Agents (beta) session carry on while a tool call waits for your answer. As a result, the `session.status_idle` event with `requires_action` can come much later than the call, or not at all. Respond to each call as soon as its `agent.custom_tool_use`, `agent.tool_use` or `agent.mcp_tool_use` event shows up. On a reconnect, the idle event's `stop_reason.event_ids` list can also be incomplete.